**Team plan. Claude asks before every Outlook email it sends. Can I skip that?**

Only in two cases. On Team and Enterprise plans, Claude asks each time before using Microsoft 365 connector tools that send or change things, such as email, Teams messages, calendar events, and automatic replies. The exceptions are when your admin set that tool to Always allow on or after November 9, 2026, or when your organization added the connector for the first time after November 9, 2026. You can then choose Always allow for the tool if your admin allows it. An Always allow choice you made earlier can take effect right away, so the prompts may stop immediately. Neither exception applies in organizations that have enabled HIPAA. "Automatically approve" mode and scheduled tasks follow separate rules.